**Q: Every month I'm re-explaining our FX policy and materiality threshold to Claude Cowork and re-attaching the same template. Do I really have to start from zero each close?**

No. Create a Claude Cowork project from your intercompany folder. With a project, the FX policy, the materiality threshold, and the journal entry template stay attached for every close, so you don't have to supply them again. The folder still does its usual job during the reconciliation: Cowork reads the subledger exports and FX rate sheet from it, then writes the matched workbook and the journal entry draft back to it. The project is what carries those standing items from one month's close to the next.